Dispatchers at a trucking firm ask an assistant on Claude Opus 4.7 for full rerouting plans when a highway closes. The plans are good, but they take too long to finish writing, and the developer has been trimming them to save seconds.

Fast mode, a research preview, added Claude Opus 4.7 on May 12, 2026. It offered significantly faster output token generation at premium pricing. Turning it on took two request settings plus the `fast-mode-2026-02-01` beta header:

```json
{
  "model": "claude-opus-4-7",
  "speed": "fast"
}
```

This fragment shows only the two relevant fields. Pricing, rate limits, and waitlist access were the same as for Claude Opus 4.6 fast mode, so the developer had to account for the waitlist and the higher price before restoring full-length plans.